**Checking whether a wakeup delay was clamped (TypeScript Agent SDK)**

The delay requested for a wakeup in the Claude TypeScript Agent SDK can be clamped, meaning adjusted to fit within limits. An app detects this through the boolean `wasClamped` and reads the delay actually used from `clampedDelaySeconds`. The time the wakeup is set for appears in `scheduledFor`, as an epoch timestamp in milliseconds. These three values always come back in `ScheduleWakeupOutput`, the result of the `ScheduleWakeup` tool.

```typescript
function logWakeup(output: { scheduledFor: number; clampedDelaySeconds: number; wasClamped: boolean }) {
  if (output.wasClamped) console.log(`Delay used: ${output.clampedDelaySeconds}s`);
  console.log(new Date(output.scheduledFor));
}
```